Two people at a university technology transfer office come to the same desk with different starting points. A chemist can describe her new coating process in a few sentences but knows no filings related to it. A licensing manager has only a number copied from a competitor's product sheet.

The Clerq MCP, a patent retrieval and analysis plugin listed in the Claude marketplace, accepts both kinds of query. It allows users to search for patents using natural language, meaning an ordinary written description, or using patent numbers. The chemist can type her description of the process as the query. The licensing manager can supply the patent number instead. Neither has to convert their starting point into the other form before searching Clerq's patents.